**Account scope of Claude Opus 5.6 thinking blocks**

Thinking blocks from Claude Opus 5.6 are tied to an account. They work in the account that produced them or in a linked account, and the API drops them anywhere else. On the Claude API, an account means an organization. If you run several accounts, replay every stored conversation through the one where it originated. Moving conversations between organizations you own is a matter to raise with your account team, who can discuss linking them.